Sofia is designing a sports Q&A bot and wonders whether offering Claude a search function means every question will trigger a lookup. She would like to see how easy and time-sensitive questions get treated.

The Claude Cookbook "Tool choice" notebook ran this test on Claude Haiku 5.5 with `tool_choice={"type": "auto"}`, the setting that lets Claude decide whether to call a tool. It offered a mock `web_search` tool, and the system prompt said to search only for queries Claude could not confidently answer.

Asked "What color is the sky?", Claude Haiku 5.5 answered directly. It also answered "Who won the superbowl in 2022?" without the tool, naming the Los Angeles Rams. For "Who won the most recent Miami Grand Prix?" it called `web_search`, because it could not be sure its knowledge was current. The same setup fits Sofia's mix of questions.